**I figured hallucinations would be handled early on in Anthropic's prompt engineering tutorial, as a basics topic. Is that where it is?**

No, it comes late. Avoiding Hallucinations is Chapter 8 of Anthropic's Prompt Engineering Interactive Tutorial and opens the Advanced level. The other Advanced chapter is Chapter 9, Building Complex Prompts, which deals with industry use cases. Since the course in the anthropics/courses GitHub repository is meant to be taken in chapter order, learners reach these two after the three Beginner chapters and the four Intermediate ones. An appendix of even more advanced methods follows Chapter 9.